**Shell commands and file edits in the sandbox**

*Our integration sends `code_execution_20250522`. I'd like Claude to run shell commands and edit a config file inside the container. Can that version do it?*

No. `code_execution_20250522` is the legacy version of Claude's code execution tool, and its only capability is running Python. Bash commands and file operations arrived with `code_execution_20250825` and are supported by that version and the later ones, `code_execution_20260120` and `code_execution_20260521`.

On a current version, Claude can run system commands and create or edit files in Anthropic's sandboxed container. Existing Python code execution continues to work as before; a Bash call can simply be `python analyze.py`. Change the tool's `type` to a current version, and review any code that parses responses, since the results come back under new block types.